An image pinned to `ant` CLI 1.32.0 has served a boat-rental company's booking agent with nothing but a per-session credential. The roadmap now adds notes that carry over for returning customers, and the developer asks whether the pin can stay.

It has to move. In Claude Managed Agents (beta), a worker inside a self-hosted sandbox can run on the work item's secret alone, without the environment key, from `ant` CLI 1.32.0, but using memory stores takes 1.33.0 or later. Workers built on an SDK have their own minimums for running on the secret alone:

- Python SDK 1.5.0
- TypeScript SDK 0.125.0
- Go SDK 1.72.0

A worker older than its minimum exits with an error and runs no tool calls. The message names the environment key, yet the fix is to upgrade the worker. The key gives access to every session in the environment and stays out of the sandbox.